After three owners, a travel itinerary planner has Claude API credentials scattered through code, shell settings and configuration files. The new maintainer needs to know which one the app really uses.

The Anthropic SDK checks sources in a fixed order, and the first that yields a credential wins:

1. A constructor argument (API key, access token, or credentials) always overrides everything else.
2. `ANTHROPIC_API_KEY` or `ANTHROPIC_AUTH_TOKEN` comes next.
3. `ANTHROPIC_PROFILE` names a profile, which is a configuration file to load.
4. The Workload Identity Federation variables follow: `ANTHROPIC_FEDERATION_RULE_ID`, `ANTHROPIC_ORGANIZATION_ID`, and `ANTHROPIC_IDENTITY_TOKEN` or `ANTHROPIC_IDENTITY_TOKEN_FILE`.
5. The active profile is last, resolved from `<config_dir>/active_config` and falling back to a profile named `default`.

The maintainer starts at the code that constructs the client and works down the list, stopping at the first source that supplies a credential.